Only eligible Claude Enterprise organizations can list a project tag key's values through the API, and the capability is in beta. A request from an organization without access to project tags is answered with `404`. The limit exists because the operation, List Project Tag Values, belongs to the Admin API for project tags, whose beta is open to eligible Claude Enterprise organizations.